**`helm upgrade` timed out on self-hosted Claude Managed Agents. A timeout kills the migration, so I can just fire it again, right?**

No, the migration's Job keeps running after Helm times out, and another attempt restarts any unfinished index build. Check on it before you retry.

With `$server` holding your server Deployment's name, read the logs and then look at the Job's status in the same terminal:

```bash
kubectl -n cma-server logs job/$server-migrate
kubectl -n cma-server get job $server-migrate
```

A log that shows no problem may simply mean that a large database needs more time. In that case, wait until the Job finishes and then run `helm upgrade` again. The same checks apply when the command appears to hang.